**We're thinking about trying self-hosted sandboxes in Claude Managed Agents. My understanding is that the whole agent moves over to our servers once we do. Have I got that right?**

No, only part of it moves. With self-hosted sandboxes, announced in public beta on May 19, 2026, Claude Managed Agents can run tools in a sandbox you control instead of on Anthropic's infrastructure. Tool execution and the files it uses then run in an environment that you configure. The agent loop stays on Anthropic's infrastructure. The result is a split arrangement: Anthropic keeps running the loop, and your sandbox is where the tools execute and where their files are handled.